An hour before the board meeting, a finance manager named Daniel spots a mistake in the animated chart he made with Claude: the third-quarter growth figure is out of date. The colors, pacing and wording have all been approved, and he dreads starting over and getting something that looks different.

He doesn't need to rebuild it. The chart came from Claude Motion, the beta animation feature on Team and Enterprise plans, and every Motion animation is code. That means a single detail, whether a word, a number or the timing, can be altered while everything else remains exactly as before.

Daniel goes to the chat and types, "Change the Q3 number to 18%." He could also make the adjustment himself in the editor. The figure is corrected, and the approved parts of the animation stay as they were.